Fifteen minutes of open Q&A were part of the format that Anthropic announced for a live look back at what had shipped for Claude. Alongside the questions, attendees were to see a single launch demonstrated in full and live, so that they could learn how it works from end to end. The webinar with this planned format was "Claude Rearview Roadmap Review: October 2026".